**An agent named after a scoped package**

A design-system team wants its Claude Managed Agents helper to carry the same name as its npm package, `@acme/ui-kit`. They define it with a YAML heredoc passed to Anthropic's `ant` CLI.

Written plainly, that name would be misread. In a stdin body or a structured flag value, `ant` treats a string that starts with `@` as a file reference and substitutes the named file's contents. A literal leading `@` is escaped as `\@`, written unquoted or in single quotes:

```sh
ant beta:agents create <<'YAML'
name: '\@acme/ui-kit'
model: claude-opus-5-6
YAML
```

In a JSON body the escape is written `\\@`. The same escape applies when a body can hold text that the developer doesn't control, because `ant` otherwise sends the named local file.